**Redirects break MCP Registry HTTP verification**

Sending a client elsewhere with a `301` or `302`, whether to another host or another path, makes domain verification fail when publishing to the official Model Context Protocol (MCP) Registry, currently in preview. The Registry stops at the first response and never follows the redirect, so any status in the `3xx` range counts as a failure. Only `200 OK` is accepted. The rule applies to the HTTP authentication file, `/.well-known/mcp-registry-auth`, which the Registry requests when a publisher runs `mcp-publisher login http`.